Before scripting a bulk cleanup, a site reliability engineer looks over her organization's machine sign-in rules for Claude. They grant different kinds of access, and she needs to know which ones a script can retire and which might need a person.

The deciding field is each federation rule's `oauth_scope`. A federation rule binds an external OIDC identity to Anthropic and mints OAuth access tokens. With an OAuth token, she can manage rules whose `oauth_scope` is `workspace:developer` or `workspace:inference`, and managing includes archiving. For rules with any other scope, she may need a Console session.

Her script can send rules with those two scopes to the Claude API's beta Archive Federation Rule endpoint, `POST /v1/organizations/federation_rules/{federation_rule_id}/archive`, using an `org:admin` OAuth token rather than an Admin API key. It can list the rest for handling through a Console session if needed.